Dispatchers at a freight company keep one chat open for a whole shift, and the vendor running their shipment-tracking server sometimes adds or edits tools during the day. The developer wants Claude to see the same tools from first message to last. A Model Context Protocol (MCP) server is free to change its tools at any time, so the MCP connector in the Messages API offers tool list pinning (beta).

Send either `mcp-client-2026-09-15` or `mcp-client-2026-11-21` in the `anthropic-beta` header, choosing just one that the platform accepts. The API then records the tool list each server returns, and that list can be pinned, for instance by copying it into the `tools` field of the server's `mcp_toolset`, the entry that configures its tools. Once pinned, a vendor's edit no longer alters what Claude receives partway through the conversation. The older `mcp-client-2025-11-20` header has no pinning.